**Why the API key gets sent in place of the admin access token**

If the SDK or the `ant` CLI sends an API key during customer-managed encryption key (CMEK) setup on Claude Platform although an access token is configured, both credential variables are probably set. In that situation the API key wins. The CMEK calls in the Admin API require an access token with the `org:admin` scope, so remove `ANTHROPIC_API_KEY` from the environment and keep the token in `ANTHROPIC_AUTH_TOKEN`.

```bash
unset ANTHROPIC_API_KEY
export ANTHROPIC_AUTH_TOKEN="<org-admin-access-token>"
```